"Absent is not zero" is a rule that the `daily-production-report` floor schematic follows in the Claude for Manufacturing plugin. A confirmed machine with no output or downtime row reads "no data" in neutral grey. It is excluded from every average, named in the list under the schematic, and never shown as 0% OEE (overall equipment effectiveness). A machine that has a row but no computable OEE, meaning output with no scrap or no ideal cycle time recorded, is neutral grey "OEE N/A", with availability still shown and the reason listed.